Before launch, a QA engineer on a car-rental booking assistant wants to watch the fallback screen appear for real, not through a mocked reply. The failure she needs is rare: a Claude API structured outputs response ending in `schema_enforcement_failed`, which models later than Claude 5.5 can return when output doesn't match the schema.

She can provoke it by sending a short prompt to a model that returns this stop reason, with this raw JSON schema:

```json
{
  "type": "object",
  "properties": {
    "next": { "$ref": "#" }
  },
  "required": ["next"],
  "additionalProperties": false
}
```

Every object must contain another object, so no JSON can satisfy it. Recursive schemas aren't supported; the API accepts this one, and it should be used only for this test. She sets `max_tokens` to at least 1,024 (`maxTokens` in Java and PHP, `MaxTokens` in C# and Go), because a lower value can stop the request at that limit first.